**Q: Are there cases where the Admin API can't finish creating a customer's EFS workspace? I'm writing the error handling for our provisioning job.**

Handle `baa_confirmation_required`. When the Admin API request to create a customer-linked Enterprise Frontier Safeguards (EFS) workspace on Claude Platform returns it, the workspace has to be created in the Claude Console instead.

Have the job hand that customer to an Organization Admin. On the Console's Workspaces page, the admin follows **Create workspace** and selects **Use this workspace exclusively for one of your customers**, **Enterprise Frontier Safeguards**, the customer's bucket for both storage settings, and any key. The admin should double-check the customer and key, since the customer can't be changed or removed later and a key attachment is permanent.